**Q: I'm following along with RAG for Claude on Vertex AI and I've reached the embeddings part. What Python package do I need to add, and how do I import it?**

Install the Google GenAI SDK, which the Claude Academy course on Claude with Google Cloud's Vertex AI uses for embeddings, the lists of numbers that represent a text's meaning. The package name is `google-genai`:

```bash
pip install google-genai
```

The Python import is spelled differently from the package name:

```python
from google import genai
```

This SDK is how the course reaches `text-embedding-005`, the embedding model it uses on Vertex AI. A RAG (retrieval-augmented generation) pipeline built with Claude needs such a model because Claude can't generate embeddings directly.